**Choosing between Zoom WebSockets and Zoom webhooks**

A backend can receive Zoom meeting events in two server-side ways. With webhooks, Zoom sends an HTTP request to the application's endpoint for each event. With WebSockets, the application holds a persistent connection and events arrive over it. The Zoom plugin's guide "Retrieve Meeting Details and Subscribe to Events," in the anthropics/knowledge-work-plugins repository, compares the two on four aspects, which can be posed as questions.

**How quickly must events arrive?** The guide rates WebSocket latency as lower and attributes this to the persistent connection. It rates webhook latency as higher, since a new HTTP request is made per event.

**How much setup is acceptable?** Webhooks are the simpler option in the guide's comparison, needing just an endpoint URL. WebSockets are described as more complex because Server-to-Server (S2S) OAuth is required.

**Can the application run a public endpoint?** A webhook receiver needs one, and it must also verify signatures on incoming requests. A WebSocket client has no exposed endpoint.

**What will the events feed?** The guide names real-time dashboards and high-frequency events as the best fit for WebSockets. For standard backend processing it points to webhooks.

| Aspect | WebSockets | Webhooks |
|---|---|---|
| Latency | Lower | Higher |
| Setup | More complex, S2S OAuth required | Simpler, just an endpoint URL |
| Security | No exposed endpoint | Public endpoint plus signature verification |
| Best for | Real-time dashboards, high-frequency events | Standard backend processing |